The Claude text watermark is an imperceptible signal that supported Claude models embed directly in the text they generate. It travels with copied and pasted text and may persist through some editing, but it has limits. Once the text has been heavily edited, paraphrased, translated, or mixed into other writing, the watermark may no longer be detectable. A negative detection result on such text does not show that Claude had no part in producing it.